**Q: So if I'm reading the Claude for Legal approach correctly, a line like "also consider related doctrines" in my skill isn't enough, and I need to write the doctrine out?**

That's right. The contributing guide for anthropics/claude-for-legal tells contributors to "put the doctrine in the skill," and it specifies that this means the actual checklist, not a pointer to "and also think about."

It gives two illustrations. If a skill's mode covers patents, it should cover design patents. If a mode covers overtime, it should cover the regular-rate formula. The instruction follows from the guide's design principle that a skill's SKILL.md encodes the right behavior, with the shared guardrails in the plugin's CLAUDE.md acting only as the net.